Mei runs support operations and wants Claude to answer only when mentioned throughout her Slack workspace. She plans to set that once for the whole workspace, together with the model and the standing guidance.

Most of the plan works. In the Claude Tag API (beta, Claude Enterprise plans), a workspace takes the same settings as a channel with one exception, `reply_mode`, which controls when Claude replies. Mei can change `enabled`, `instructions`, `model`, `environment_id` and `guest_policy` with `POST /slack_workspaces/{id}`, and the channels inherit them. The reply behavior goes on each channel, using its `slch_` identifier as `CHANNEL_ID`:

```bash
curl -X POST \
  "https://api.anthropic.com/v1/organizations/claude_tag/slack_channels/$CHANNEL_ID" \
  -H "content-type: application/json" \
  -H "x-api-key: $ANTHROPIC_API_KEY" \
  -H "anthropic-version: 2026-10-21" \
  -H "anthropic-beta: experimental-claude-tag-2026-10-21" \
  -d '{"settings": {"reply_mode": {"type": "mention_only"}}}'
```

Some values aren't available in every channel or organization.